# Compatibility checklist for MCP server and plugin authors targeting Claude Code

Authors of MCP (Model Context Protocol) servers and Claude Code plugins can test their work against four changes released between July 7 and July 11, 2026.

- [ ] **Expect more entries in `roots/list`.** Claude Code 2.1.203 (July 7, 2026) added the session's additional working directories to the MCP `roots/list` result. It also began sending `notifications/roots/list_changed` when that set of directories changed, so a server has a signal that an earlier list is out of date.

- [ ] **Avoid two reserved names.** Setup instructions should not tell users to call the server "Claude Browser" or "Claude Preview". Version 2.1.205 (July 8, 2026) reserved the first name alongside the second, and user-configured servers could no longer register as either.

- [ ] **Remove `${user_config.*}` from shell-form commands.** Version 2.1.207 (July 11, 2026) started rejecting the pattern to fix a shell-injection problem. The replacement depends on where the command lives:

| Plugin component | Replacement |
|---|---|
| Hook | Exec form (`args` array) or `$CLAUDE_PLUGIN_OPTION_<KEY>` |
| Monitor | Read the value inside the script, from a config file or the server's `env` block |
| MCP headersHelper | Read the value inside the script, from a config file or the server's `env` block |

- [ ] **Point users to the right place for option values.** Plugin option values are stored as `pluginConfigs`. In 2.1.207, Claude Code stopped reading them from a project's `.claude/settings.json`. User settings, `--settings` and managed settings remained the only honored sources.